A genealogy agent digs through parish registers and census indexes in long sessions, and its developer has turned on context editing. The family tree it builds depends on dates and names that lookups returned many steps earlier. The agent runs on Claude Sonnet 5 and is headed for Claude Opus 5.6.

For an agent that uses context editing, the Claude Opus 5.6 migration checklist has a specific step: check that the agent saves tool results. The developer runs a long search on `claude-opus-5-6` in development and confirms that the records found along the way are being saved.

The step is listed for Messages API code coming from Claude Opus 5.5, 5, 4.8, 4.7, 4.6, 4.5 or 4.1, and from Claude Sonnet 5.5 or 5. Among the checklist's starting models, only Claude Sonnet 5.6 doesn't have it.